Amazon Bedrock is the exception among the platforms that offer Claude Opus 5.6. The other listed platforms use `claude-opus-5-6`, while Bedrock's `bedrock-runtime` endpoint, home of the `InvokeModel` and `Converse` APIs, expects `global.anthropic.claude-opus-5-6`. The leading `global` lets AWS route requests worldwide. Confining requests to a single geography takes that geography's prefix instead, and Claude Opus 5.6 might not accept it, so check which prefixes the model takes before switching.